# Worked example: checking assertions against an Anthropic federation issuer

The `anthropic_federation_issuer` data source in the Anthropic Terraform provider shows the conditions that an external OIDC identity provider's JSON Web Tokens (JWTs) face in the jwt-bearer exchange. Suppose a hypothetical issuer reads back these values, with `archived_at` unset:

```
issuer_url               = "https://idp.example.com"
max_jwt_lifetime_seconds = 3600
check_jti                = true
```

**Token A** has `iss` set to `https://idp.example.com/`, with a trailing slash. The `issuer_url` attribute is the `iss` claim value and incoming JWTs must match it exactly, so this token fails the match. The issuer's `name`, an admin-chosen slug, is a separate identifier.

**Token B** has an `exp` (expiry) 7200 seconds after its `iat` (issued-at). That spread exceeds the 3600 seconds allowed here. The attribute can range from 1 to 176400 seconds, which is up to 49 hours.

**Token C** carries `exp` but no `iat`. Assertions need both claims, and a missing `iat` is rejected.

**Token D** carries a `jti` (JWT ID) claim and is presented a second time. Because `check_jti` is true, the exchange enforces JTI single-use as replay protection, and the reuse violates it.

**Token E** has no `jti` claim. The check applies only to assertions that carry one, so this token is accepted without single-use enforcement, provided it meets the other conditions.

If `archived_at` were set, every rule referencing the issuer would reject token exchange, including for Token E.